With `ant apply`, agent and environment definitions for Claude Managed Agents live as files under version control, and the CLI command syncs them. This is the recommended way to define both kinds of objects. The Python SDK calls `client.beta.agents.create` and `client.beta.environments.create` remain available, but they are intended for situations in which an agent or environment has to be provisioned programmatically.

```bash
ant apply
```